# Completion conditions in Claude Code: the `/goal` command

In an ordinary exchange with Claude Code, a turn ends and control comes back to the person at the keyboard. The `/goal` command changes that rhythm. It records a completion condition, a statement of what must be true when the work is finished, and Claude carries on toward it without a prompt for every step. Whenever a turn ends, a model examines whether the condition holds. A verdict of "not yet met" causes Claude to begin a further turn rather than hand control back.

A goal removes itself in three situations:

1. The condition has been satisfied.
2. The evaluating model concludes that the condition is impossible to satisfy.
3. A turn fails on an error that the user has to fix.

A person can also end a goal early by running `/goal clear`.

The feature is meant for substantial jobs whose end state can be verified. Typical cases include moving a module to a new API until every call site compiles and the tests pass, building out a design doc until each acceptance criterion holds, breaking a large file into focused modules until every one falls under a size budget, and clearing a labeled issue backlog until nothing remains in the queue. Each of these pairs a body of work with an "until" clause that can be checked.

A goal extends the session that is currently open, as do `/loop` and Stop hooks, the two other ways of continuing between prompts. Jobs that need to happen whether or not a session is open, such as nightly tests or morning triage, belong in cloud or Desktop scheduled tasks instead.